**State validation at `/api/auth/token`**

The `/api/auth/token` endpoint in the In-Client OAuth example of the partner-built Zoom plugin (Anthropic's `knowledge-work-plugins` repository) checks the `state` value before it exchanges the authorization code. It compares the `state` in the request body with the random value saved earlier in the session, as CSRF protection. A mismatch ends the request with HTTP 403 and the error `'Invalid state'`.

```javascript
// Validate state (CSRF protection)
if (state !== req.session.state) {
  return res.status(403).json({ error: 'Invalid state' });
}
```